**Can I trust the filename on a sandbox download?**

*My Python script downloads reports from the Claude API code execution tool and saves each under the name it came with. A reviewer flagged this. The sandbox is isolated, so what's the risk?*

The risk is on your own disk. A name containing segments like `../` could send the write outside the folder you intended, which is a path traversal attack. Always sanitize the filename before writing, with `os.path.basename()` in Python or `path.basename()` in TypeScript, and write to a dedicated output directory:

```python
import os

def save_download(filename, data, output_dir="reports_out"):
    os.makedirs(output_dir, exist_ok=True)
    safe_name = os.path.basename(filename)
    with open(os.path.join(output_dir, safe_name), "wb") as f:
        f.write(data)
```

The `basename` call strips the directory part from the name, and the output directory keeps downloads in one place.